**I'm working with the beta sessions part of the Claude API and want a thread's events streamed to me instead of listed. I assumed I'd add `/stream` after the events path, so `.../threads/{thread_id}/events/stream`. Is that right?**

Not quite. The `stream` segment comes directly after the thread ID, with no `events` segment in between. The endpoint is called Stream Session Thread Events, and in the Claude API's beta sessions reference it is:

```
GET /v1/sessions/{session_id}/threads/{thread_id}/stream
```

It uses the GET method and identifies the thread by two path values, the session's ID in `{session_id}` and the thread's ID in `{thread_id}`. The path ending in `/events` belongs to a different endpoint, List Session Thread Events, so the two URLs differ only in their last segment.